**Tool count of the Managed Agents TypeScript MCP server**

The TypeScript MCP server quickstart for Claude Managed Agents, in anthropics/claude-quickstarts, registers nine tools. Eight of them correspond 1:1 to Managed Agents endpoints. The ninth, `wait_for_idle`, plays a different role: it is the shim between SSE (server-sent events, a streamed format) and the request/response pattern. All nine run through one set of handlers, and that set serves both of the server's transports, stdio and HTTP.